A data engineer named Tomasz wants Claude Code to look at a slow import job every half hour, and he needs to tell his teammate how far the checks might drift from the clock.

A recurring session-scoped scheduled task, meaning a prompt that Claude Code repeats within a session, starts each run late on purpose. The delay is up to half the gap to the next run and never more than 30 minutes. The one exception is a task that runs every five minutes.

| Schedule | Each run starts |
| :- | :- |
| Every 10 minutes | 0 to 5 minutes late |
| Every 30 minutes | 0 to 15 minutes late |
| Hourly, or less often such as daily | 0 to 30 minutes late |

Tomasz's half-hourly check can therefore trail its scheduled minute by as much as 15 minutes. A daily version would be capped at 30.